Two channels report what a long-running Claude Managed Agents session is doing. For live, back-and-forth interaction, most traffic travels over the SSE event stream. For the major state changes, such as the agent starting to run or the session pausing at its budget, an application can skip repeated status requests and be notified instead. That second channel is webhooks, a beta feature that complements the event stream.